# Listing spend limit increase requests in the Claude API

The Claude API includes an organization endpoint named List Spend Limit Increase Requests, which the API reference groups with its beta organization endpoints. It is called with `GET /v1/organizations/spend_limit_increase_requests` and returns the organization's spend limit increase requests with the newest first.

Two rules shape what comes back. First, a request that is still pending carries a live `spend_summary` for the requester, meaning the user who asked for the increase. Second, when a requester is no longer a member of the organization, that person's requests are left out of the results. The list is therefore not a complete history of every request ever made.

The response body has two top-level fields. `data` is an array of `BetaSpendLimitIncreaseRequest` objects, and `next_page` is either a string or null.

In the example response that the API reference gives, each object in `data` has these ten fields:

| Field | Example value |
|---|---|
| `id` | `"id"` |
| `actor` | an object |
| `created_at` | `"2019-12-27T18:11:19.117Z"` |
| `period` | `"daily"` |
| `resolution` | `{"type": "decision"}` |
| `resolved_at` | `"2019-12-27T18:11:19.117Z"` |
| `resolved_by` | an object |
| `spend_summary` | an object |
| `status` | `"approved"` |
| `type` | `"spend_limit_increase_request"` |

These values are illustrations. `"daily"` is one example of `period`, and `{"type": "decision"}` is one example of `resolution`, so code that reads the list should not assume that either is the only possible value.